A developer on a concert-venue seating assistant has booked a fifteen-minute slot to change whether Anthropic's team reviews flagged traffic in one workspace. She plans to flip it herself and test right away.

Both the person and the timing may need adjusting. The setting is Anthropic Human Review on Claude Platform, under which a small, specialized Anthropic team can review what automated safety monitoring finds. It is configured per workspace on the Data retention page (platform.claude.com/data-controls/retention), and it takes an Organization Admin to do so. If she doesn't hold that role, an admin has to make the change.

A change can take up to 2 hours to apply, so a test after fifteen minutes may still reflect the old state. On Anthropic-managed storage, turning review off requires Enterprise Data Controls, which is in beta.